An apartment-leasing chatbot talks to Claude through Amazon Bedrock's Converse API. Once a renter picks a building, the developer wants to slip that building's rules into the running chat as operator instructions and add a tour-scheduling function.

The first wish is a mid-conversation system message. Bedrock supports the feature, but the API matters: Converse accepts none at all. The InvokeModel API accepts them on fewer models than other platforms do, excluding ARN-versioned models and older Mythos models. The developer therefore moves that call to InvokeModel and picks a supported model that is not ARN-versioned. Claude Sonnet 5 is unsupported on any platform.

The second wish is a mid-conversation tool change, which is in beta. According to the docs, it does not work through InvokeModel, so that move solves only the instructions half of the plan.